Getting from nothing to a stream in Claude Managed Agents takes four steps at minimum: first the agent, next the environment, then the session, and finally the stream. Three of those, namely agents, environments and sessions, are building blocks of the product, and vaults are the fourth. A first run also depends on meeting prerequisites plus requirements on account and region, which fall under onboarding.